A university systems administrator has registered a desktop app at the campus login service and now must tell the Claude app where students and faculty authenticate before it can reach Google Cloud.

In Claude Desktop on 3P with Google Cloud's Agent Platform (formerly Vertex AI), that information goes in `inferenceVertexWorkforceOidc`, an object available since version 1.10628.0. It describes the organization's OpenID Connect identity provider for Workforce Identity sign-in. Users sign in there, and the app exchanges their ID token at GCP STS.

The only attribute marked required is `clientId`, the OAuth client ID of the desktop app registration, which is a public client using PKCE. She also supplies either `issuer` or both `authorizationUrl` and `tokenUrl`. The space-separated `scopes` attribute can stay unset, since it defaults to `openid profile email offline_access`.